**Same code, different customer, different result**

A white-label scheduling assistant runs under each customer's own Claude API organization. Its low-latency mode, which sends only new messages, works for most customers and fails with a 400 on the first request for two of them.

That mode is built on message threads (Messages API beta, header `message-threads-2026-08-12`). Threads aren't supported for organizations that have HIPAA readiness enabled or Inference hooks turned on. The cause is an organization setting, so editing the prompt or tools won't help.

Such a request is rejected with `error_code` `thread_unsupported_request`. When `error.details.unsupported` is present, it reads `hipaa` or `inference_hooks`. On either value, the assistant should leave out the `thread` parameter and beta behavior for that customer and send the full conversation, `system` and `tools` on every turn.